Monday brings three chores for Priya's candle shop on Etsy. The large jar needs to cost more, a new batch of green jars has arrived, and the amber jar has sold out and should be switched off.

All three fall under change-option-prices, a skill in the Variations & Personalization for Etsy plugin for Claude. It changes the price or stock of variations, the options such as size or colour on an Etsy listing. It works at three scopes: one option, one combination or the whole grid.

Raising the large jar's price is a change to one option. If only the small green jars came in, that restock touches one combination. A change across every size and colour would cover the whole grid. The skill's stated uses match her list: making a size cost more, restocking a colour and turning off a sold-out option.